**Reading the status words in Claude Platform release notes**

Anthropic's release notes signal a feature's or model's stage with a few recurring phrases. Four entries from 2024 illustrate four stages.

**"Available as a beta feature."** Prompt caching received this label on August 14, 2024. Developers using the Claude API could now cache prompts and reuse them, but the feature was marked beta. It became usable without a beta header on December 17, 2024.

**"Out of beta."** Tool use reached this stage on May 30, 2024. The practical consequence was that a beta header, the request header that opts in to a beta feature, was no longer required. The change held on the Claude API, Amazon Bedrock, and Vertex AI alike.

**"Now available."** Claude Sonnet 3.5 was announced with these words on June 20, 2024, for the same three platforms. The accompanying description, "our most intelligent model yet," was tied to that date and should be read as a statement about June 2024.

**"Announced the deprecation."** On September 4, 2024, Anthropic announced that the Claude 1 models were deprecated. Deprecation and retirement were separate events with separate dates: the Claude 1 and Instant models were retired on November 6, 2024, about two months later.

Platform scope deserves the same attention as the status phrase. The tool use and Claude Sonnet 3.5 entries each listed three platforms, whereas the prompt caching beta entry named only the Claude API.